**`DeletedUserProfile` object (Claude API)**

`DeletedUserProfile` is the object that the Claude API's Delete User Profile endpoint (`DELETE /v1/user_profiles/{user_profile_id}`) returns. It has three fields:

- `type`, the object type, which is always `"user_profile_deleted"`.
- `user_profile_id`, a string with the identifier of the deleted profile, prefixed `uprof_`.
- `id`, a deprecated string that always has the same value as `user_profile_id`.

Code that reads the response should use `user_profile_id` rather than `id`.